An editor at a recipe website needs 8,000 old posts tagged by cuisine before a redesign in two days. He asks his developer two things: can all of them go in one submission, and how long will it take?

Anthropic's October 8, 2024 announcement of the Message Batches API answered both. The API processes groups of queries, called batches, asynchronously, and developers could send up to 10,000 queries per batch. Each batch was processed within 24 hours, and Anthropic said it was often much quicker. At one query per post, the 8,000 posts fit under the 10,000-query limit in a single batch, and the 24-hour window falls inside the editor's two days. A larger archive would need to be split across several batches of up to 10,000 queries each.